**Q: What file permissions does the connect token need before I bring up the MCP tunnel containers? Claude Enterprise, Docker Compose.**

Store it as `data/connect-token` with mode `0400`, owner `65532` and group `65532`. The connect token is what Anthropic accepts when the tunnel client connects. Run this from the deployment directory in bash or zsh and enter the token at the prompt:

```bash
(
  sudo -v && printf 'Connect token: ' && read -rs TOKEN; echo
  [ -n "$TOKEN" ] && printf %s "$TOKEN" |
    sudo install -m 0400 -o 65532 -g 65532 /dev/stdin data/connect-token &&
    sudo ls -l data/connect-token
)
```

Look at two things in the `ls -l` listing: the time should be the current time, and the size should be above zero. Once both check out, start the stack:

```bash
docker compose up -d
```